On his laptop, Dmitri's video-transcoding tool worked every time Claude Code called it, even though it ran silently for about ten minutes. After he moved the MCP server to a shared host so that his studio colleagues could reach it at a URL, the same job began failing.

The code didn't change, but the connection did. Claude Code's idle timeout, the longest it waits without a result or a progress update from an MCP tool, has a default that depends on how the server is connected:

- A server on your own computer, over stdio: 30 minutes.
- A server at a URL, over HTTP: five minutes.

Ten silent minutes fit within the stdio default and exceed the HTTP default. Dmitri should have the tool send progress updates, short messages on how far along it is, well under five minutes apart. Each one resets Claude Code's timer.